**Would an anti-generic design directive clash with the detailed spec I already send? And is there a longer version anywhere?**

The two work well together. The `<frontend_aesthetics>` snippet is a short system-prompt block that tells Claude Sonnet 5 to avoid overused fonts, cliched color schemes, predictable layouts, and cookie-cutter design, and to use unique fonts, cohesive colors and themes, and animations. It pairs with both approaches to design variety: specifying a concrete alternative, as you do, and having the model propose options before building.

For a fuller treatment, read the frontend-design skill in the anthropics/claude-code repository on GitHub:

```text
plugins/frontend-design/skills/frontend-design/SKILL.md
```